Before launch, the developer of a community theater's rehearsal planner wants to watch the assistant hit a hard backend limit on purpose.

Anthropic's calendar-agent tutorial for the Claude API stages that test in Python, with a tool dispatcher that raises errors deliberately (shortened here):

```python
def run_tool(name, tool_input):
    if name == "create_calendar_event":
        if "attendees" in tool_input and len(tool_input["attendees"]) > 10:
            raise ValueError("Too many attendees (max 10)")
        return {
            "event_id": "evt_123",
            "status": "created",
            "title": tool_input["title"],
        }
    raise ValueError(f"Unknown tool: {name}")
```

More than 10 attendees triggers the first `ValueError`, and an unrecognized tool name triggers the second. The loop catches the exception and returns its text in a `tool_result` block with `is_error: true`.

The test prompt requests a one-hour all-hands with 15 invitees. In the expected output, `claude-opus-5-6` reports that the calendar allows only 10 attendees per event, then offers to split the meeting into two sessions or let the user name 10 people to prioritize.